**Q: Here's my idea for saving money. Partway through an agent session, when the steps get easy, I swap to a cheaper Claude model and keep reusing the prompt cache I've built up. That works, doesn't it?**

The cache won't survive the swap. Prompt caches are model-specific, so switching models breaks them. For that reason, Anthropic's article on agent harness design, published April 2, 2026, advises against changing models during a session. If some of the work calls for a cheaper model, the article recommends using a subagent, which forks into a fresh context window to isolate work on a specific task. The main session stays on its original model.